**What `prefix_mismatch_behavior` might not clear**

`prefix_mismatch_behavior` is the Claude API beta setting for the error saying a thinking block is bound to a different conversation, on preserved-thinking models such as `claude-haiku-5-5`. Several similar-looking errors lack that wording, and the setting might not clear them:

- a message that stops after "Invalid `signature` in `thinking` block"
- a message that says "cannot be modified"
- a message about `budget_tokens`
- a message about `temperature` or a prefilled reply